Compaction, the Claude API's server-side edit that replaces a conversation with a summary and continues, comes in an on-demand form and a token-threshold form. Anthropic's documentation prefers on-demand compaction over the token-threshold form wherever the platform offers it. That preference is conditional on availability, so a developer should look at the Compaction documentation page for the feature's current status and the platforms that support it before designing around it.